**Tracking Claude Code subscription usage without Enterprise**

*Small shop here, a mix of Team and Pro logins for Claude Code. The Claude Code Analytics API skips us and we can't use the Claude Enterprise Analytics API. Any options left?*

Two options remain for usage from subscription sign-ins:

- **Analytics dashboard in claude.ai:** available on Team and Enterprise plans. See https://code.claude.com/docs/en/analytics.
- **OpenTelemetry export:** works on any plan. See https://code.claude.com/docs/en/monitoring-usage.

With your mix, the claude.ai dashboard is available on the Team plan but not on Pro, while OpenTelemetry export works for both. The Claude Code Analytics API skips you because subscription usage is attributed to a claude.ai organization, and that API covers only usage authenticated against a Claude Console organization.